**One PHP codebase, separate staging and production workspaces on AWS**

Suppose the same PHP code runs in staging and in production against Claude Platform on AWS, each with its own workspace. Passing the ID in code works, with `$id` holding the right value:

```php
$client = new Anthropic\Aws\Client(workspaceId: $id);
```

The alternative in the Anthropic PHP SDK is to let each environment define the ID through an environment variable named `ANTHROPIC_AWS_WORKSPACE_ID`. Two conditions hold in both setups: the client is in beta, and `aws/aws-sdk-php` is a soft dependency that it requires.